**Is an "AI-native SDLC" just a fancy name for having AI write the code faster?**

No, the idea is broader than code generation. The Claude Academy AI-native SDLC playbook (SDLC stands for software development lifecycle) closes on exactly this point. Its conclusion is that models, and the harnesses built around them, have grown more advanced, and that this lets an organization change far more than the way it produces code. The whole software development lifecycle is open to transformation. Faster coding is one part of the picture, and the playbook's claim covers the entire process by which an organization develops software.